A support lead at a small software company already works in Claude for much of the day, and she wonders whether she can look up and handle customer tickets there too, instead of switching to her help desk each time a question comes up. Her team runs its support on Pylon.

The Claude Marketplace on claude.com has a listing for this. The Pylon integration is described there in one line: "Search and manage Pylon support issues." It gives access to Pylon's customer support platform directly from Claude, for three purposes that the listing names: searching customer issues, managing them, and resolving them. To get it, she opens the Pylon page in the Claude Marketplace and selects "Add to Claude," a link that opens in a new tab.